The difference between the web search tool and the web fetch tool on Claude Platform lies in where each one begins. Web search starts with something to look for: it searches the web and cites the results it finds. Web fetch starts with specific URLs: it retrieves those addresses and reads their content into Claude's context. Their basic versions in the Claude API are `web_search_20250305` and `web_fetch_20250910`, respectively, and both are server tools that the API runs itself.